Which organization, which account, and what message? Those are the questions to answer when you ask Anthropic for help with a Claude Platform linked cloud account. For example, an admin whose Azure subscription shows “This subscription couldn’t be linked” in the Verification Portal names their organization, supplies the subscription ID, and reproduces that wording unchanged. For more help with verifying or linking problems in general, the Anthropic account team and Anthropic support both accept a request built this way.